**Our dashboard plots `input_tokens` as prompt size, and the graph fell off a cliff the day we enabled caching on the Claude API. Did our prompts shrink?**

They didn't; the dashboard is reading a partial number. With prompt caching, `input_tokens` counts only the uncached tokens after the last cache breakpoint. Add three usage fields for the full figure:

```text
total_input_tokens = cache_read_input_tokens + cache_creation_input_tokens + input_tokens
```

`cache_read_input_tokens` covers tokens retrieved from cache, and `cache_creation_input_tokens` covers new tokens written to it.

Take a 200k-token document that is already cached, followed by a 50-token question. Usage shows 200,000 read, 0 created and 50 input, for a total of 200,050. Track all three fields, since the breakdown matters for understanding both your costs and your rate limit usage.